A Transcript in Enterprise Frontier Safeguards (EFS) reaches a customer's own bucket on one condition: the request led to a Safety Case, a record that the customer's team reviews. Requests without a Safety Case send no Transcript, the readable copy of prompts and responses, to that bucket. The platform, a business serving the customer with Claude, should still keep secrets out of text it adds, since a customer who holds the bucket and sends requests might infer that text with no Safety Case at all.